`~/.claude/plugins/config/claude-for-legal/commercial-legal/CLAUDE.md` is the practice profile of Anthropic's Commercial Counsel plugin (`commercial-legal`, in the anthropics/claude-for-legal repository). It is the file that the plugin's `review-proposals` skill updates when an attorney approves a playbook change proposed by the playbook-monitor agent. The plugin is built around this team practice profile, which a cold-start interview writes.

```
~/.claude/plugins/config/claude-for-legal/commercial-legal/CLAUDE.md
```